An online marketplace sends thousands of tiny calls to the Claude API, each sorting one listing into a category. The developer keeps a local counter to guess how many more calls are allowed, but several workers run at once and their counters disagree.

Claude API responses carry the real figures for the request rate limit in three headers:

| Header | Meaning |
| --- | --- |
| `anthropic-ratelimit-requests-limit` | Maximum number of requests allowed within any rate limit period |
| `anthropic-ratelimit-requests-remaining` | Requests left before being rate limited |
| `anthropic-ratelimit-requests-reset` | Time when the request limit is fully replenished, in RFC 3339 format |

Each worker can read `anthropic-ratelimit-requests-remaining` after a call and slow down as it approaches zero. The limit header gives the ceiling to compare against, so the code needs no hard-coded number, and the reset header tells when full capacity returns.